Discounts of up to 75% were one of three things Anthropic brought to nonprofits in December 2025. The second was a set of connectors for Blackbaud, Candid, and Benevity, and the third was an AI Fluency course, free of charge and built with GivingTuesday. Anthropic launched these together as Claude for Nonprofits, and it followed up on October 26, 2026 by announcing a plugin of the same name.